Tunde runs the newsroom tooling at a regional paper. His team keeps improving the agent that drafts the morning wire digest, yet the scheduled runs still behave like the release from launch day. He never fixed a version in Terraform, so he assumed the deployment would track each update.

A deployment made with the `anthropic_beta_deployment` resource of the Anthropic Terraform provider does not track updates that way. With `agent.agent.version` left out, the deployment pins the latest agent version only when it is created or when the agent `id` changes. Tunde's configuration looked like this:

```terraform
agent = { agent = { id = "agent_011CZkYpogX7uDKUyvBTophP" } }
```

To follow new versions, he adds `version` inside the inner `agent` object and sets it to the agent's own `version`. As that value advances and he applies the configuration, the deployment moves to the newer version.